After a reorganization at an engineering consultancy, three former analysts are gone, yet staff still use the outdated estimating add-ons those analysts passed around. Wen, an Owner on the firm's Claude Enterprise plan, wants them out of circulation.

Items shared by someone who left a Team or Enterprise organization keep working until the sharing is stopped. Wen ends it in three steps:

1. In **Organization settings**, open the **Inventory** tab of **Plugins & skills**, or the **Plugins** page, and select **Review** in the notice about former members.
2. Select a person in the list, then select **Stop sharing** for one item, or stop sharing all of that person's items at once.
3. Confirm.

Everyone the item is shared with loses access right away, so Wen should tell the people who still use these plugins and skills before confirming.